`CLAUDE_CODE_PROCESS_WRAPPER`, Claude Code's variable for starting its own processes through a corporate launcher, is ignored on Windows. The launcher contract depends on `exec`, which Windows doesn't support. A Windows machine with the variable set runs every process unwrapped and keeps working, and the only signal is a warning in the debug log. If an organization's launcher policy covers Windows, the variable doesn't satisfy the policy there, and those machines should be counted as unwrapped when the rollout is planned.